**Mid-conversation tool changes reverted after I pruned history**

*Early in a Claude API conversation I sent a `tool_removal` block. After a later compaction I deleted everything before the new summary, and the removal seems undone. Bug?*

That's expected. With threshold compaction (beta, `compact_20260112`), you may drop all messages before a later `compaction` block when it has a summary and no async tool call was running at it. Doing so also undoes any `tool_addition` or `tool_removal` block that was among the dropped messages, so your removal went away with the message that held it. An addition would be undone in the same way.

Before pruning, look through the messages you're about to discard for both block types so you know which tool changes you'll lose.